Four colored dots mark each employee's Claude course on the intranet of a bicycle manufacturer, and the developer has to decide what each color means and what happens if a fifth value turns up.

The value to read is `status.type` on each Claude Academy enrollment from the Admin API:

| `status.type` | Meaning |
| --- | --- |
| `enrolled` | Signed up, with no lesson started or quiz taken on Claude Academy |
| `in_progress` | Started a lesson or took a quiz |
| `completed` | Finished the course; this status is final |
| `withdrawn` | Withdrew from the course |

Anthropic can add statuses, so the mapping needs a default branch that treats any unrecognized value as not completed. Only an exact match on `completed` should turn the dot green. Logic such as "anything other than `enrolled`, `in_progress` or `withdrawn` is done" would wrongly count a new status as finished.